# Code review: resource listing in an MCP server and its test client

This review covers a Model Context Protocol (MCP) server and a test client written against the 2026-07-28 specification. The server declares:

```json
{ "capabilities": { "resources": {} } }
```

The test client sends:

```json
{ "jsonrpc": "2.0", "id": 1, "method": "resources/list", "params": { "cursor": "optional-cursor-value" } }
```

**Empty capability object: approved.** The server emits no list-change notifications and no per-resource updates. The `listChanged` and `subscribe` features may be advertised separately, together or not at all, and a server with neither may leave both fields out.

**List that grows after a read: must change.** The handler remembers which files were read on a connection and adds neighboring files to later `resources/list` answers on that connection. That breaks two rules, because the returned set MUST NOT differ per-connection and MUST NOT shift as a side effect of other requests on the connection. Change as such is allowed: the set MAY change over time and MAY even be empty. What the server owes is the set currently available to the requesting client.

**Filtering by granted scopes: approved.** The handler returns only the resources that the caller's granted scopes permit. This resembles the previous problem but is allowed. The set MAY vary by the authorization presented on the request, since credentials are per-request input and not connection state.

**Missing `_meta` in the test client: must change.** The request above carries no request metadata. The specification's resource examples drop it only for brevity, and every real request MUST include the required `_meta` fields. The request metadata consists of `io.modelcontextprotocol/protocolVersion`, `io.modelcontextprotocol/clientInfo` and `io.modelcontextprotocol/clientCapabilities`. The same fix applies to the client's `resources/read` calls.